Per-ticket costs from a model comparison came out well above what a concert-ticketing support agent pays today, even for cheaper-looking settings. The agent reuses a long cached policy prefix on the Claude Messages API, and the comparison ran each model and effort pairing fresh.

Those readings are cache-cold. Claude's prompt cache is per-model, and top-level effort shapes the rendered prompt, so the pairings, or cells, cannot be counted on to share cached content. Production will cost less than the measured figure by the cache rate. There are two remedies. The team can warm each cell before recording its cost, checking that `cache_read_input_tokens` is nonzero in responses. Otherwise they leave the cells unwarmed and annotate each reading as cold, so that nobody mistakes it for a production cost.